**We've been writing our own valuation prompts for months and they're hit or miss. Does Anthropic offer ready-made ones for finance teams?**

Anthropic's Financial Analysis Solution (FAS), its foundation for building financial services AI agents, includes a Financial Prompt Library. The library holds prompts for four tasks: DCF modeling, comparable analysis, earnings interpretation and risk assessment. Anthropic calls these prompts "battle-tested" and says they encode best practices from leading financial institutions; both descriptions are Anthropic's own. For valuation work, the DCF modeling and comparable analysis prompts in the Financial Prompt Library are the ones closest to what you've been writing.